A founder of a small design studio in Manchester is told to have a lawyer look over an AI decision before it is final. She has never hired one and asks where to begin.

The use-case-triage skill in the ai-governance-legal plugin (anthropics/claude-for-legal) includes a pointer for people in her position. It appears in the attorney-review gates shown to Non-lawyer users before an APPROVED classification and before a NOT APPROVED one that cuts off a use case. For finding an attorney, solicitor, barrister or other authorised legal professional, the skill names the professional regulator's referral service as the fastest starting point:

- US: the state bar
- England & Wales: the SRA or Bar Standards Board
- Scotland, NI, Ireland, Canada, Australia: the Law Society
- elsewhere: the jurisdiction's equivalent

For the Manchester founder, that means the SRA or the Bar Standards Board.